**The session paused at $20, but the bill shows less**

An engineer caps a Claude Managed Agents (beta) session at $20, sees it pause for budget, and later finds a smaller charge. This can happen when the organization has negotiated discounts. The cap doesn't track contracted pricing: the platform keeps a running total of the session's consumption priced at public rates and checks the budget against that. The name for this running total is list cost.